**Q: Helm, Compose, programmatic access... too many options. I only want to see a Claude Platform MCP tunnel work once. Which combination?**

Pick Docker Compose with manual credential provisioning. For local testing of MCP tunnels (research preview on Claude Platform), that pairing is the shortest path. In practice, you leave **Set up programmatic access** switched off when you create the tunnel in the Claude Console. You then copy the tunnel's domain and token yourself and upload your CA certificate through the Console.

Treat this setup as a local test only. When you move to production, follow the "Deploy with Helm" guide or the "Deploy with Docker Compose" guide instead of the quickstart.